**A complete `notifications/progress` example**

`notifications/progress` is the Model Context Protocol (MCP) method, in specification version 2026-07-28, that informs the receiver of progress on a long-running request. The message below carries the `progressToken` `"oivaizmir"`, which ties it to the initial request. It reports a `progress` of 50 against a `total` of 100 and includes the `message` "Reticulating splines...".

```json
{
  "jsonrpc": "2.0",
  "method": "notifications/progress",
  "params": {
    "progressToken": "oivaizmir",
    "progress": 50,
    "total": 100,
    "message": "Reticulating splines..."
  }
}
```